# Worked example: sorting a Claude Enterprise feature list by BAA status

An administrator wants to label each Claude Enterprise feature on an internal help page. The organization has activated HIPAA compliance and accepted a version of Anthropic's Business Associate Agreement (BAA) after 12/2/25. The list reads: Chat, Voice, Web Search, Research, Skills, Connectors, "Ask Your Org," Claude for Microsoft 365, and Claude Slides.

**Label 1: covered.** Chat, Voice, Web Search, and Research go here. They are Eligible Services under BAA versions accepted after 12/2/25, and this organization meets that condition.

**Label 2: usable, with a gap in coverage.** Four items belong here, for three different reasons.

- Skills are not covered by the BAA. They are also off by default where HIPAA is enabled, so members see them only after an Owner turns on **Skills** in the "Policy" tab of **Organization settings > Plugins & skills**.
- MCPs / Connectors and Enterprise Search ("Ask Your Org") can be used, but the agreement doesn't extend to data sent to third parties through them.
- Claude for Microsoft 365 can be used, but some of its features are in beta and uncovered.

For all four, the administrator who enables the feature is responsible for ensuring the workforce uses it in compliance with applicable legal obligations.

**Label 3: not available.** Claude Slides goes here. HIPAA-ready organizations can't use this beta product yet, and the same holds for the betas Claude Design and Claude Docs.